A Google Drive file added to a Claude chat is a copy, made at the moment the user picks the file. Claude works from that copy, so edits made in Drive afterward are not in it. There are two ways to get the edited version in front of Claude. The user can add the file again in a later message, or, with the Google Drive connector turned on in the conversation, ask Claude to read the file from Drive.